With a homepage at `https://www.example.com` and `example.com` proven in the Claude Console, you can add `https://auth.example.com/callback` as a redirect URI on a live app without triggering Anthropic's review. Sign in with Claude (beta) exempts URIs that fall under the proven domain of the homepage or of an existing registered redirect URI, provided that the added URI and the homepage are each on a proven domain.